# Repository or Disclosure Schedule: Comparing Two Contract Inputs

The integration-management skill in the corporate-legal plugin of Anthropic's claude-for-legal repository can build its post-closing contract list from several inputs. The two compared here differ widely in how much they reveal.

| | Connected repository | Disclosure schedule |
|---|---|---|
| What it is | Google Drive, Box, SharePoint, or a VDR (virtual data room) still accessible post-close | The Material Contracts schedule in the disclosure schedules of the purchase agreement uploaded in `--init` |
| When it applies | A repository is connected | Neither a repository nor an uploaded list is available |
| What Claude is told to capture | Filename, path, counterparty, contract type, assignment clause text, change of control clause text if present, annual value if stated | Parties and contract types only |
| Assignment clauses | Read from each document | Need manual review |

An unseen clause is different from a missing one. The skill uses the mechanism value `not_reviewed` when the assignment clause could not be read or located. It uses `silent` when the contract has no assignment clause at all. In the silent case assignment defaults to governing law, so Claude is directed to look up the governing-law default, cite the rule that controls, put the contract in Tier 2, and flag it for an attorney to review.

Whichever input supplies the list, the skill creates one tracker entry per contract with its counterparty, type, value, mechanism and tier. The starting status follows from the tier:

- Tiers 1 and 2 (consent needed) begin at `consent_pending`.
- Tier 3 (change of control provisions) begins at `coc_triggered`.
- Tier 4 (auto-assign) begins at `no_action`.
- Contracts that were not reviewed begin at `not_reviewed`.